A developer building a wedding-planning assistant fires off a summary request and lets the couple keep chatting. When the summary lands, her code has no idea which messages it covers, because the list is now longer than it was at sending time.

Background compaction on Claude Platform (beta, header `compact-2026-09-04`, select models) solves this in its first step. The compaction request, which asks Claude for a summary block, goes out with the history exactly as it stands, and the application writes down how many messages that request held. In Python this takes one line just before the request starts:

```python
sent = len(history)
```

The number matters because new turns pile up between sending the request and using its result. Those turns aren't in the summary, so the swap has to leave them alone. With the count saved, her code knows to replace only the first `sent` messages.